512 tokens is the lowest threshold at which Claude prompt caching will store a prefix, and it belongs to the newest models. In the Opus line it covers Claude Opus 5, 5.5 and 5.6. It also covers Claude Fable 5, 5.1 and 5.2, Claude Mythos 5, 5.1 and 5.2, Claude Sonnet 5.5 and 5.6, and Claude Haiku 5.5. This figure is their minimum cacheable prefix, and it is worth confirming in the prompt caching docs before an application depends on it.